**Q: How do I get Claude Code to know about Anthropic's skills repository so I can install things from it?**

Register the repository as a Claude Code Plugin marketplace. Run this command inside Claude Code:

```
/plugin marketplace add anthropics/skills
```

The argument, `anthropics/skills`, is the name of the GitHub repository that contains Anthropic's implementation of skills for Claude, which are folders of instructions, scripts and resources that Claude loads for specialized tasks. Registering the marketplace is the first step. Installing a specific set of skills comes afterward, and the repository's README names two plugins to choose from, `document-skills` and `example-skills`.